A data analyst at a grocery chain builds a monthly report of what is attached to each Claude Tag setup. So far she has fetched entries one at a time from IDs saved in a text file, and she misses any ID that nobody wrote down. In the Anthropic Python SDK, the beta `list(bundle_id, **params)` method needs only the ID of the Claude Tag bundle. It exists on a bundle's `credentials`, `domains` and `targets`, and sends GET to the collection path, such as /v1/organizations/claude_tag/bundles/{bundle_id}/credentials. Results are cursor-paginated, meaning that they come in pages: `SyncPageCursor[BetaClaudeTagBundleCredential]`, `SyncPageCursor[BetaClaudeTagBundleDomain]` or `SyncPageCursor[BetaClaudeTagBundleTarget]`. Here `client` is the SDK client:

```python
bundles = client.beta.organization.claude_tag.bundles
credentials = bundles.credentials.list(bundle_id)
domains = bundles.domains.list(bundle_id)
targets = bundles.targets.list(bundle_id)
```